To keep the pass rate of `high` effort on the Claude API, or slightly beat it, for roughly 40% less, give only failed tasks a second attempt at a higher level. Anthropic calls this re-running failures. A plain reduction is faster but can hurt quality: drops reached 34 points depending on the task and the model, with 3.3 on one research agent. In exchange, long coding tasks ran about 30% to 52% cheaper at `medium` and about two thirds cheaper at `low`, relative to `high`. That second lever is lower effort.